While writing an inventory of the tokens on the build team's machines, an infrastructure lead at a retailer notes that everything on the hosts running Claude's Slack sessions is useless unless it passes through the company's proxy. A colleague flags the line as too broad.

The colleague is right. In a Claude Tag self-hosted environment, sessions run on runners inside the company network. A self-hosted Agent Proxy, in public beta, is the proxy the company runs to carry their outbound traffic. By default, runners behind it and their sessions hold tokens that work only through a self-hosted Agent Proxy for their environment. Some tokens on the runner also work without the proxy, however, such as the secret the runner starts with. The inventory should list two groups: tokens tied to the environment's proxy by default, and tokens like the starting secret that aren't.